Complicated subway mapping and itinerary logic had stopped previous models on one engineer's side project, but Claude Opus 4.6 at max effort "went further than others," in his words. He also observed that, because the model could use the browser and test on its own inside Lovable, "you can feel a difference in autonomy." Anthropic's February 9, 2026 article on early access attributed both remarks to Alexandre Pesant, Lovable's engineering lead.